Noor administers her company's shared repository of Claude Code plugins. At its top level sit the plugin folders and a `.claude-plugin/marketplace.json` file. She wants to test every plugin from her local checkout without moving that file out of the way.

In Claude Code v2.1.281 or later, she can pass the whole folder to `--plugin-dir`, the flag that loads plugins for one session:

```bash
claude --plugin-dir ./company-plugins
```

The plugin folders load as long as that top-level `.claude-plugin/` directory holds no `plugin.json`. Each plugin folder must be an immediate subfolder with its own `.claude-plugin/plugin.json` manifest and no leading `.` in its name. Claude Code doesn't read the marketplace file here, so nothing is installed or enabled from it. Noor is testing the plugin folders on disk, and this run tells her nothing about the marketplace file's contents.